**When input-side tuning doesn't pay**

A short prompt made mostly of required reference text, used in tasks with only a few model calls, leaves little to gain from some input-side levers. The example agent in the Claude Cookbook's Claude API latency guide (November 2, 2026) had that shape. Its low call count is why message threads were dropped, since their per-call saving never accumulated. Its prompt length is why cache pre-warming was dropped. The policy manual, which the tasks depended on and which filled most of the prompt, is why sending fewer input tokens was dropped.